A PhD advisor keeps receiving proposals shaped like "use this method to do that in this organism," with everything decided in advance. He wants a simple menu of looser framings for his students. The Parameter Fixation Strategy reference in Anthropic's bio-research plugin names four common strategic choices, each fixing one parameter and letting others float, meaning they may change:

- Fix the system; question and tool float.
- Fix the question; system and tool float.
- Fix the tool; system and question float.
- Fix the application; system and tool float.

The system is the organism, cell type, tissue or molecule, the question is the biological phenomenon, the tool is the experimental approach, and the application is the practical goal. According to the reference, most failure modes in ideation involve fixing too many parameters at the outset, so he asks each student to pick one of the four.